The eval-audit-and-sweep guide has a suggestion for eval CLIs that expose only `--model` and offer no way to set thinking or effort. First find the one place where the harness calls the LLM by grepping for any of these:

```
litellm
anthropic
client.messages
completion(
```

Then add a few lines that read the extra parameters from environment variables and merge them into the call kwargs. The sweep runner sets those variables per cell. The patch stays confined to the agent-side call so that judge and user-simulator calls are unaffected. Environment variables are preferred over new CLI flags because they need no argparser changes.